Dead weight describes a scaffold instruction that an engagement census shows the model is not following. The census counts, in a Claude app's transcripts, the artifacts each instruction calls for and subtracts the marker's appearances in the prompt itself. When that corrected count lands near zero, the instruction triggers nothing. Such text is nearly free for as long as it is cached, which means that deleting it will not reduce the app's cost.